Every Friday a systems administrator at a university takes screenshots of the company-login settings for Claude and compares them with last week's to spot changes. The habit misses anything switched and switched back in between.

Anthropic's Compliance API logs single sign-on (SSO) changes as activities. He calls `GET /v1/compliance/activities` and supplies these values for `activity_types[]`:

```text
org_sso_add_initiated
org_sso_connection_activated
org_sso_connection_deactivated
org_sso_connection_deleted
org_sso_toggled
org_sso_group_role_mappings_updated
org_sso_provisioning_mode_changed
org_sso_scim_welcome_email_toggled
org_sso_seat_tier_assignment_toggled
org_sso_seat_tier_mappings_updated
```

The first five cover starting SSO setup, activating, deactivating or deleting the connection, and turning SSO on or off. The other five cover group role mappings, the provisioning mode, the welcome email for SCIM-provisioned users, seat tier assignment and seat tier mappings. He cannot add `exclude_activity_types[]` to the same request, and he continues through pages until `has_more` is `false`.